**What Claude needs in order to review a credit**

To say where a borrower stands against policy, Claude needs the deal's own documents. Three of them make up the context: the underwriting workbook, the statements, and the covenant package, such as one sent over by a relationship manager. A user can drag those files in directly. When they already sit together in a deal folder, the user can instead grant Claude access to that folder through the Claude desktop app.